**Smoke tests pass on the new Zoom Meeting SDK React Native wrapper, so the upgrade checklist is finished, isn't it?**

Not quite, because one step remains. In the Zoom plugin, a partner-built Claude plugin in Anthropic's knowledge-work-plugins repository, the upgrade checklist for the wrapper has five steps, and smoke tests are the fourth. The fifth and last step is re-validating the Android and iOS setup requirements from the docs. The checklist names what to review there: permissions, min/target SDK, and pod/gradle notes. The plugin's version drift guidance calls for these repeat checks because the wrapper and the native SDKs evolve.